When a chart appears in the Claude Code terminal, whether a user requested it or it sits beneath metrics results returned by a Model Context Protocol (MCP) server, one component produced it. That component is a mod included in Claude Code as a built-in, announced by Anthropic on November 20, 2026, and its name is easel.